**Letting Claude Code work with your issue tracker and other tools**

Reading issues in Linear or GitHub, querying a database, and reaching Slack or an observability stack all require a link between Claude Code and those tools. Many developers connect their issue tracker first. The link is a server entry that lists a server package and its env vars, typically an auth token, created with `claude mcp add` or written in a `.mcp.json` file at the root of the project. After Claude Code restarts, `/mcp` verifies the connection. The mechanism behind all of this is MCP.